**Can the Claude Enterprise Analytics API show what my users have done so far today?**

Not through the engagement and adoption endpoints, which cover user activity, summaries, projects, skills, and connectors. Each one returns a per-day snapshot for the date you specify, and a day's data typically becomes available by about 13:00–13:30 UTC on the following day. Until that point, the most recent available day is usually 2 days before the current UTC date. Early on March 10 UTC, for example, the newest snapshot is usually March 8. March 9 typically arrives by about 13:00–13:30 UTC on March 10, and March 10 itself follows a day later. These times are typical rather than guaranteed, since late upstream pipelines delay the data and freshness varies by query.